One platform group runs both a database-migration coding agent and a customer-support agent. A manager proposes the same goal for each: 99% of input served from stored context.

Production data on prompt caching suggests lower, separate targets. In Anthropic's aggregate of first-party Claude API agent loops for the 14 days ending August 23, 2026, the top decile of coding organization-days read 95.9% or more of input tokens from the cache. For support, research, data and other agents, the top-decile threshold was 94.2% to 94.8%. About 72% of coding organization-days read 80% or more, so a coding agent under 80% trails most of its peers. For deep runs, a six-hour sample of coding requests with 25 or more prior tool calls split into 92% cache read, 7% cache write and under 1% uncached. The migration agent's long jobs can be compared with that split.